A consultant runs the same role-lookup script for several clients. It succeeds for one client and comes back with HTTP status 400 for another, and he wants to know what to report before he blames his code.

His script uses Get RBAC Role, `GET /v1/organizations/rbac_roles/{rbac_role_id}`, a beta Claude API endpoint that retrieves a role-based access control (RBAC) role by ID. Two of its specific error codes share status 400: `organization_type_not_supported` and `parent_organization_required`. Since the status is identical, he tells them apart by reading `error.details.error_code` in the response body, and he passes the exact code on to the client.

He should also confirm what kind of organization the client has, because the RBAC Roles API is available to Claude Enterprise organizations only. If the body carries neither code, the failure may be one of the general HTTP errors that any method can return.